**Get Workspace Member (Claude API)**

Get Workspace Member is the Claude API operation that retrieves a single member of a workspace. It is one of the five operations of the organization Workspace Members resource and is called with GET:

```
GET /v1/organizations/workspaces/{workspace_id}/members/{user_id}
```

Two placeholders appear in the path. `{workspace_id}` is the ID of the workspace and `{user_id}` is the ID of the user. Update Workspace Member and Delete Workspace Member use this path too, with POST and DELETE respectively.